Effort in Managed Agents sets how many tokens Claude spends when responding, through `effort` on the agent's model object or in a session's model override. Besides the Claude API, three platforms list it as available: Amazon Bedrock, Claude Platform on AWS and Claude Models on Google Cloud (Anthropic managed). Amazon Bedrock (bedrock-runtime), Claude Models on Google Cloud (Google managed), Microsoft Foundry (hosted on Anthropic) and Microsoft Foundry (hosted on Azure) list effort only for the Messages API.